**Q: Turning off Claude Approvals. What order?**

Claude Approvals, the GitHub pull request check that reports who still has to approve, is turned off in four steps:

1. Check how GitHub treats stale approvals. Where GitHub requires approvals, turn on **Dismiss stale pull request approvals when new commits are pushed**.
2. Stop requiring the check by removing **Claude Approvals** from the required checks of each branch protection rule and ruleset.
3. Turn Approvals off at the scope you want: one repository, a GitHub organization, or the whole Claude organization.
4. Dismiss Claude's review in GitHub on the open pull requests that Claude approved.

If you also plan to suspend or uninstall the Claude GitHub App, or unlink your GitHub organization, wait until Approvals is off.